**Q: My SigV4 flags and version header are in place for the review-item request on AWS. Have I left anything out?**

Check for the workspace header. On Claude Platform on AWS, the curl example for Get Review Item (`GET /v1/compliance/review/items/{item_id}`, beta Compliance API) names the workspace alongside the SigV4 credentials and the `anthropic-version` header:

```bash
-H "anthropic-workspace-id: $ANTHROPIC_AWS_WORKSPACE_ID"
```

Of the three platform examples, only the AWS one sends `anthropic-workspace-id`; the direct Anthropic API and Google Cloud (Anthropic managed) examples don't. Keep it distinct from `anthropic-user-profile-id`, a separate header that you send when the flagged message was recorded with a user profile (`uprof_...`) and leave out when it was recorded with none.